To hold a conversation with Claude from code, a program sends its messages in an HTTP `POST` request to the `/v1/messages` path of the Claude API. With the base URL included, the request target looks like this:

```
POST https://api.anthropic.com/v1/messages
```

A support assistant that relays what a customer typed to a Claude model would use this route. Anthropic's name for the endpoint that carries these conversational exchanges is the Messages API.